Two analysts at a retail chain lost their Claude Desktop tools when the company limited what staff could install. Priyanka had installed hers from the directory, and Wendell had installed his from an `.mcpb` file. The administrator has now approved both tools, and each analyst asks what to do next.

The tools are desktop extensions, local MCP servers that run on a member's computer, and the approval is an addition to the desktop extension allowlist on a Team or Enterprise plan. The answer depends on how each copy was installed.

Priyanka does nothing. A directory-installed extension that Claude Desktop turned off comes back on the next time the app checks the allowlist, and no reinstall is needed.

Wendell has a step to take. A copy installed from an `.mcpb` file doesn't come back, so he installs the extension again, this time from the directory.